# Worked example: from G-spread to a rich/cheap call with `/analyze-bond-rv`

The `/analyze-bond-rv` command in the LSEG Financial Analytics Plugin (a partner-built plugin in the anthropics/financial-services GitHub repository) derives a residual spread for a bond from two curves. The figures below are made up to show the arithmetic, and "bp" means basis points.

**First curve: risk-free.** The command has Claude call `interest_rate_curve` for the bond's currency, listing first and then calculating. The curve is interpolated at the bond's maturity to compute the G-spread, the bond's spread over that risk-free curve. Suppose the G-spread comes to 140bp.

**Second curve: credit.** Next comes `credit_curve`, which is searched by country/issuerType and then calculated. The value that matters is the credit curve spread at the maturity matching the bond. Suppose it is 125bp.

**The residual.** The command defines it as a subtraction:

```
residual spread = bond G-spread minus credit curve spread at matching maturity
```

| Case | G-spread | Credit curve spread | Residual | Reading |
|---|---|---|---|---|
| A | 140bp | 125bp | +15bp | Cheap |
| B | 110bp | 125bp | -15bp | Rich |

In case A the residual is positive, and the command treats a positive residual as cheap. Case B shows the reverse: the G-spread falls below the credit curve spread, the residual is negative, and the bond counts as rich.

**Where the result appears.** The command instructs Claude to open its output with the rich/cheap assessment and the evidence supporting it. For case A, the finding that the bond is cheap would therefore come before the spread decomposition and scenario tables.